Add 148 tokens written with a 5-minute lifetime to 100 tokens written with a 1-hour lifetime and you get 248, the total number of prompt cache writes in the Claude API response below. That arithmetic holds for every response that uses prompt caching, so a usage dashboard can rely on it. The total is `cache_creation_input_tokens`, and the parts are the values inside `cache_creation`.

```json
{"input_tokens": 2048, "cache_read_input_tokens": 1800, "cache_creation_input_tokens": 248, "output_tokens": 503, "cache_creation": {"ephemeral_5m_input_tokens": 148, "ephemeral_1h_input_tokens": 100}}
```

The JSON shown is the content of the response's `usage` object.